Tomasz works in revenue operations and has two worries before the monthly review. He suspects deals are stalling somewhere, and he doubts the records are accurate enough to tell. Anthropic's sales plugin, in the knowledge-work-plugins repository, has a separate skill for each worry.

For the first, `pipeline-review` reports the health of the pipeline, meaning the open deals, stage by stage. It covers coverage, aging, conversion and at-risk deals.

For the second, `crm-hygiene-check` audits opportunities, the deal records in the CRM (the system that holds customer and deal data). It looks for missing fields, stale dates and stage mismatches. The audit is read-only, so Tomasz can run it without any record being changed. One skill describes how the deals are doing, and the other finds problems in the data about them.